A tutoring platform grades essays by making Claude submit scores through a function call every time. The developer then switched on reasoning by hand to the same request with `thinking: {type: "enabled"}`, and the Claude API began returning an error.

Two settings are in conflict. Requiring a call is forced tool use, set with a `tool_choice` type of `tool` or `any`. The `enabled` thinking type is manual extended thinking. On models that accept forced tool use, forcing returns an error alongside manual extended thinking but works with adaptive thinking. He can remove the manual setting or move to adaptive thinking. A forced response skips thinking anyway and carries no `thinking` block, so if he wants reasoning before the call, `auto` is the choice.

Claude Fable 5.2 and 5.1, Mythos 5.2 and 5.1, Opus 5.6 and 5.5, and Sonnet 5.6 and 5.5 reject forcing under any thinking setting.